Checking each thing an agent does, keeping its permissions to the necessary minimum, and limiting the harm once a compromise happens: these three steps are how Anthropic summarizes Zero Trust for agent deployments. The third step is worded around when a compromise occurs. The exact instruction, from the guide "Zero Trust for AI Agents", reads: "Verify every agent action, grant minimum necessary permissions, contain damage when compromise occurs."